A provisioning run at a coworking space operator crashed partway through, after giving Claude its booking tools in some Slack channels but not others. The log is incomplete, and the developer hesitates to rerun it over channels that were already handled.

The booking tools are a Claude Tag Bundle, a named set of access, and each attachment is a Bundle target. Attaching a Bundle again in the same channel or workspace returns the existing Bundle target, so the whole loop can run again. In Python:

```python
import anthropic

client = anthropic.Anthropic()

for channel_id in ["slch_011CZkZmRt4vNq8sHbYw2KdX"]:
    target = client.beta.organization.claude_tag.bundles.targets.create(
        "capp_011CZkZjLP1cWxj5EtMmdgbq",
        target={"type": "slack_channel", "slack_channel_id": channel_id},
    )
    print(target.id)
```

The rerun also recovers the `btgt_` target IDs needed for detaching later. The Claude Tag API is in beta for Claude Enterprise organizations only, and the key needs `write:claude_tag`.